A startup engineer wants to ship a feature to real customers using a Model Context Protocol (MCP) extension. She can handle an occasional break, provided it is written down somewhere.

An extension in the Beta stage of SEP-3392 (created 2026-09-25) matches that tolerance. She can recognize one by its location, `specification/beta/<name>` inside an `ext-<area>` repository. To get there, the extension had to pass an Extensions Track SEP.

Real usage of a Beta MCP extension is welcome, but the design is not frozen. Any change, including a breaking one, can still be made with Extension Maintainer approval only, meaning a pull request approved by at least one Extension Maintainer who is not its author. Breaking changes are expected to be rare, and they are documented, so she should watch for them after launch.